**How do I get the actual bash commands into Claude Code's `tool_decision` telemetry?**

Set the environment variable below and run Claude Code 2.1.157 or later:

```bash
OTEL_LOG_TOOL_DETAILS=1
```

Since that release, `tool_decision` telemetry events include a `tool_parameters` field when the variable is set to `1`. The field carries bash commands as well as MCP and skill names. Its inclusion is conditional on `OTEL_LOG_TOOL_DETAILS=1`, so check that variable first if your `tool_decision` events arrive without those details.